**Q: Where does the fraud-detection skill in Anthropic's healthcare plugin get the data it checks claims against, and how do I download it?**

A: It uses public reference data. The skill, in the GitHub repository anthropics/healthcare, runs deterministic checks called detectors, and these join claims against about 32 public reference tables stored in `reference.duckdb`. Prose policy documents sit alongside them in `policy/`. A single script fetches both the tables and the policy text:

```
node scripts/fetch-reference.js <quarter>
```

Replace `<quarter>` with the quarter whose data you want. The database ends up in a directory named for that quarter.